Deciding whether to replay a conversation, drop threading or re-raise depends on knowing why a request with `thread` failed. In the Python SDK, wrap the call in `except anthropic.APIStatusError as e` and walk the body so that a non-dict body or a missing key can't break the handler:

```python
body = e.body if isinstance(e.body, dict) else {}
code = ((body.get("error") or {}).get("details") or {}).get("error_code")
```

The path being read, `error.details.error_code`, is where message threads, a Messages API beta, put their error codes.